`block[:cache_control] = {type: "ephemeral"}` enables prompt caching on one tool result in the Claude Ruby SDK's beta tool runner. The assignment is applied to each block whose `:type` is `:tool_result` in the last entry of `runner.params[:messages]`, provided that entry has `:role` equal to `:user` and an Array as `:content`. The surrounding loop calls `runner.next_message` and ends when that returns nil or when `message.stop_reason` is something other than `:tool_use`.

```ruby
loop do
  message = runner.next_message
  break unless message

  tool_results_message = runner.params[:messages].last

  if tool_results_message && tool_results_message[:role] == :user && tool_results_message[:content].is_a?(Array)
    tool_results_message[:content].each do |block|
      if block[:type] == :tool_result
        block[:cache_control] = {type: "ephemeral"}
      end
    end
  end

  puts message.content
  break if message.stop_reason != :tool_use
end
```